Quoted numbers in Claude cost-reduction search guidance come from behavior measured on representative benchmark evals. The exception is a figure that comes from a practitioner report, which is noted as such. These numbers let a developer anticipate the shape of results before running a search for lower cost. They do not replace measurement, and each one should always be re-measured on the eval belonging to the app in question.